**Q: I refreshed the Claude connector submission page and my OAuth client secret vanished. Is it broken? And can I look the secret up after I submit?**

Nothing is broken. With Anthropic-held client credentials, the developer portal stores the secret when you submit, so reloading the page before submitting means you have to enter it again. After submission the portal doesn't show the secret again.

Once the listing is published, Claude uses that client for new connections, with some exceptions. For example, a client that an admin in the user's organization entered for your server's URL is checked before yours. Sign-ins through Enterprise Managed Auth, which connects an organization's users without a consent screen, don't use the portal client at all.